# Troubleshooting: Claude Code self-hosted runner and orchestrator

These entries apply to Claude Code self-hosted environments, in public beta on Team and Enterprise plans. The runner executes cloud sessions on your hosts, and the optional orchestrator starts runners as sessions queue.

**The orchestrator keeps retrying a connection that never opens.**
Check whether `--scm-connector-host` is set. The SCM connector isn't available, so the orchestrator retries with exponential backoff capped at 30 seconds plus jitter, sending its existing environment secret each time. Runners still start for queued sessions. Remove every `--scm-connector-*` flag.

**A fetch of a large repository is cut off after two minutes without data.**
Look at `CLAUDE_RUNNER_FETCH_SERVER_PROGRESS_CAP_MS` (Claude Code v2.1.295 or later). When it is `0` or `off`, a fetch gets no extra wait while the git server prepares its pack. Unset it to restore the `600000` default, or choose a whole number, which is clamped between `120000` and `1800000`. The wait applies per attempt and only while the server's progress numbers keep rising.

**Sessions show `The server has refused to renew this session's access to the model`.**
The runner posts this message. Setting `CLAUDE_RUNNER_DISABLE_RENEWAL_WARNING=1` (v2.1.319 or later) stops it from doing so; after each refusal, the runner then waits until the next scheduled renewal to ask again.

**The runner waits longer than `SELF_HOSTED_RUNNER_SIGKILL_GRACE_MS` before exiting.**
That variable (default `30000`) governs how long the runner waits for the OS to deliver `SIGKILL` to a child stuck in uninterruptible I/O. A floor overrides low values: `--post-session-hook-timeout-sec` plus 15 seconds, and another 30 with `--push-outcome-on-release`. The minimum is 75 seconds at defaults, and a 90-second hook timeout with that flag raises it to 135.